**A claude.ai chat that is gone before the policy period ends**

An administrator using the Compliance API may find that a claude.ai chat, file, or project no longer exists even though the organization's retention period has not passed. User deletion can explain this, since such content is kept under the organization's retention policy unless a user deletes it sooner. To review or change the policy itself, the administrator opens **Organization settings** in claude.ai and goes to the Data and privacy page.